Whether a Zoom Phone granular OAuth scope is listed without an `:admin` or `:master` ending depends on the endpoint. In the scopes reference of the partner-built Zoom plugin for Claude, unsuffixed forms such as `phone:read:ai_call_summary` turn up on endpoints for a user's call logs, a user's call history or a user's AI call summary, which are in the Call Logs table. Every scope carries one of the two suffixes in the Call Queues table and in the Carrier Reseller table.